A warehouse systems analyst learns by phone that the label printers are down. No monitoring tool caught it, so she wants to open a record in PagerDuty through the API and assign it to a specific engineer.

The `pagerduty-api` skill in Anthropic's `claude-tag-plugins` repository documents `POST /incidents` for creating an incident. The request requires a `From:` header. The reference gives the body's shape, with most keys shown without values:

```
{"incident":{"type":"incident","title","urgency":"high","service":{"id","type":"service_reference"},"priority":{"id","type":"priority_reference"},"escalation_policy":{"id","type":"escalation_policy_reference"},"assignments":[{"assignee":{"id","type":"user_reference"}}],"body":{"type":"incident_body","details"},"incident_key"}}
```

Related objects are named by an `id` plus a type: `service_reference`, `priority_reference` and `escalation_policy_reference`. Her chosen engineer goes in `assignments[].assignee` as a `user_reference`. The description of the printer failure goes in `details`, inside a `body` of type `incident_body`.